During a code review of C# that talks to Claude, one quick check is to compare each Messages call with the types handed to it. The official Anthropic C# SDK lets the client path settle the matter. If the reviewer sees `Beta` in the path, as in `client.Beta.Messages.*`, the call should be using types from `Anthropic.Models.Beta.Messages`. A path without it, `client.Messages.*`, should be using the non-beta types that live in `Anthropic.Models.Messages`.

```csharp
// client.Messages.*       -> Anthropic.Models.Messages
// client.Beta.Messages.*  -> Anthropic.Models.Beta.Messages
```